Take a Claude Managed Agents (beta) environment variable credential that currently substitutes its secret in both headers and body. Updating it with `{"body": false}` leaves it header-only, since `header` was not mentioned and stays on. A later update turning `header` off as well would be refused with a 400, because no location would remain enabled, and a create request that disables both fails the same way. These rules belong to `injection_location`, the vault credential field whose updates merge one field at a time.